**If I block a top-level Purview label in Claude, its sublabels get blocked too, right?**

No. In Claude's sensitivity label blocking, a public beta announced November 18, 2026 for Enterprise plans, blocking a parent Microsoft Purview sensitivity label doesn't block the sublabels under it. Each sublabel has to be picked on its own. An organization that adds only the parent label to its blocked list leaves files and email carrying a sublabel unblocked, so every sublabel that Claude should not read needs its own entry in the list.